**The webhook `scope` setting is fixed at creation**

The `scope` of a Claude Code Security outbound webhook can't be changed after the webhook is created. Scope determines which scan projects in the workspace the webhook covers: `single_project`, `organization_shared_projects` or `all`. The Claude Compliance API (`GET /v1/compliance/activities`) records the value on the `claude_code_security_webhook_created` activity, where the field is optional and is absent from records written before it was introduced.